**I assumed Claude's reasoning between tool calls is charged once, as output. My estimate for a long tool loop came in low, though. What did I miss?**

You missed the input side. With interleaved thinking, meaning the thinking that Claude does between tool calls, each round of thinking is billed first as output and then as input for the rest of the turn.

In a Messages API tool loop, you send each response back whole, thinking blocks included, along with the next tool result. Thinking from after the first result is therefore output when Claude generates it, and it counts as input on the remaining requests of that turn. For a task with many tool calls, put both parts in your cost estimate.